**Q: Setting a desk assignment in Zoom is a PUT rather than a POST, if I remember right? And is there a usage call for hot desks?**

You remember correctly. In the Zoom Rooms API inventory from the partner-built Zoom plugin (`rooms.md`, repository anthropics/knowledge-work-plugins), desk assignments are managed on `/workspaces/{workspaceId}/assignment`. PUT sets the assignment (`setADeskAssignment`), GET reads it (`Getadeskassignment`) and DELETE removes it (`Deleteadeskassignment`). No POST is listed for that path. A usage call exists as well: `GET /workspaces/usage`, with operation ID `getHotDeskUsage`, returns a location's hot desk usage. These operations belong to the Workspaces tag and use the base URL `https://api.zoom.us/v2`.